**Removing a worktree that may hold unsaved work**

Since release 2.1.327, Claude Code puts a question before deleting a worktree in which unsaved work may remain. If no one can answer, or the session is in don't-ask mode, the result is a refusal, unless an allow rule, auto mode or bypass permissions mode permits the removal. The tool that this change applies to is:

```
ExitWorktree
```